**`aws_region=` and region lookup for Bedrock clients**

`aws_region=` is the first place that `AnthropicBedrock()` and `AsyncAnthropicBedrock()` look for a region on the `anthropic` Python SDK 1.x. Next come `AWS_REGION` / `AWS_DEFAULT_REGION`, then the region configured for the boto3 session or `aws_profile`. With none found, construction raises `ValueError`, where 0.x warned and fell back to `us-east-1`. Hardcode that value only if it is confirmed as the region actually in use. Bedrock streams on 1.x also skip `amazon-bedrock-invocationMetrics` frames, so code consuming them loses that data.

```python
client = AnthropicBedrock(aws_region="us-east-1")
```